**Q: We've got years of analyst SQL. Letting an agent search all of it should boost accuracy a lot, shouldn't it?**

It didn't for Anthropic's data team. In its June 2026 article on self-service analytics with Claude, the team reported that giving its agent raw retrieval access to thousands of prior queries, the historical SQL from dashboards, notebooks and prior analyses, moved accuracy by less than a point. Unstructured retrieval couldn't map a new question to the right precedent. What worked was distilling the corpus into structured per-domain reference docs and reusable analysis patterns described in skills, which in Claude Code are folders of markdown the agent reads on demand. The team advises treating query history as raw material for curation, not as a source of truth the agent reads directly.